# Worked example: asking Claude about tomorrow's calendar

Priya has already connected a calendar connector to her Claude account. A connector links Claude to an outside app or service so that Claude can look up information there and act for her. Once connected, it is available in her conversations on the web, desktop and mobile, and she decides in each conversation whether Claude can use it.

She opens a new chat outside any project and selects **+** in the message box. The connector is listed under **Connectors** or **Plugins**, with a toggle beside it that controls whether Claude can use it in this conversation. The toggle is off, so she turns it on.

Next she sends a message that needs the service:

> What's on my calendar tomorrow afternoon?

Claude can ask for approval before it uses one of a connector's tools, which are the actions it can take in the service, such as searching the calendar. In this chat it does ask. **Allow once** would let Claude continue this time. Priya selects **Always allow**, which skips the prompt for that tool from now on. If she changes her mind, she can adjust the choice under the connector's tool permissions.

Later she wants Claude to stop using the calendar in this chat, so she selects **+** again and turns the toggle off. Because the chat is outside a project, the change reaches further than this one conversation: the calendar connector is also off in her new chats until she turns the toggle back on.